`claude-haiku-5-5` is both the fixed ID and the only name for Claude Haiku 5.5 on the Claude API. No date is appended to it, and no separate alias exists. Claude Haiku 4.5 differs on this point, since the Claude API accepts either the dated `claude-haiku-4-5-20251001` or the shorter `claude-haiku-4-5`. A Messages API request names the newer model like this:

```json
{
  "model": "claude-haiku-5-5",
  "max_tokens": 16000,
  "messages": [{ "role": "user", "content": "..." }]
}
```